A fiat value entered manually on a swap subtransaction in TRES Finance can still be replaced during ASC 845 repricing. Such subtransactions are flagged so the user knows about them, yet they are overwritten along with the rest, and never before the user has confirmed the batch. "Flag but still overwrite — only after the user confirmed the batch" is how the rule reads under "Already manual" in the tres-asc845-swap-reprice-skill for Claude Code.